Which audit tool Claude should call depends on what the TestDino MCP server exposes. If the server lists `get_audit_report` and `submit_audit_report`, the current split tools, those come first. A server that offers only the legacy `test_audit` tool is handled through that tool and its `action` parameter. Making up a tool missing from the available list is ruled out. These selection rules belong to `testdino-audit`, the TestDino plugin's skill for auditing Playwright test code.